Java developers who want a client for Claude Platform on AWS can find one in the Anthropic Java SDK. That AWS client arrived on 2026-05-11, roughly a month after the module's previous release of 2026-04-09. The release that introduced it was version 0.3.0 of the anthropic-java-aws module, kept in the anthropics/anthropic-sdk-java repository.